Sofia adds a hand-written dictionary describing her recipe lookup to a running agent, and every call to it returns a "not found" error along with a warning.

In the Anthropic Python SDK tool runner (with `betas=["inline-tools-2026-09-15"]`), raw definitions given to `add_tools()` are meant for server tools, which the API runs:

```py
runner.add_tools({"type": "web_search_20250305", "name": "web_search"})
```

The runner never runs a raw definition. A call to one gets a "not found" error result and a warning, and the runner stops running a function tool of the same name straight away. For the runner to execute her lookup, Sofia passes the function decorated with `@beta_tool`.

A related condition applies to MCP: an `mcp_toolset` definition also needs its server in `mcp_servers`, which `add_tools()` doesn't change.